**Per-turn effort increases for search on Claude Fable 5.1**

Effort is a setting on Claude Fable 5.1 whose levels include `low`, `high`, `xhigh` and `max`, and it can be changed partway through a conversation. That ability is useful because at `low` effort Claude Fable 5.1 calls search and retrieval tools less readily than Claude Fable 5 and leans more on memory. In some cases the simplest remedy is to raise effort on just the turns where a lookup is needed, leaving the rest of the conversation at its lower level.